The incident-response skill in Anthropic's Engineering plugin ends with three tips. The first is "Start writing immediately": don't wait for complete information, and update as more is learned. The second is "Keep updates factual", covering what is known, what has been done and what's next, with no speculation. The third is "Postmortems are blameless", which means focusing on systems and processes, not individuals.